# Post-incident review: a false "chat adoption collapse" alarm

This illustrative review concerns a reporting job built on the Claude Enterprise Analytics API.

**What happened.** An alert fired when chat and Cowork activity fell sharply over several days. Total token usage, total cost, and overall active users had not moved.

**Cause.** Employees had started using Chat and Cowork unified, which brings Cowork's features into claude.ai chat. The API files most of that activity under the product value `chat_cowork_unified` instead of `chat` or `cowork`. Once a user starts, their usage leaves the chat and Cowork figures, while their earlier days stay where they were. The job never read `chat_cowork_unified_metrics`, the object that holds this usage in user activity and in skill, connector, and plugin usage. Its product-filtered cost report missed the usage too, because `products[]` lacked `chat_cowork_unified`.

**A wrong first fix.** An engineer added `chat_cowork_unified_weekly_active_user_count` to the chat and Cowork weekly counts, and the sum overstated headcount. One person can be in both sets of counts, for example when the week spans days before and after they switched. The same can happen with `chat_cowork_unified_monthly_active_user_count`. It can also happen with `chat_cowork_unified_daily_active_user_count`, because some activity from these users, such as voice mode, can still be reported under chat or Cowork.

**Actions.**

- Alert on organization-wide figures, which the switch leaves unchanged.
- Chart the per-product counts side by side, with no sum.
- Set no thresholds on how a user's activity divides between products on the day they start or the day the feature is turned off for them. That split is not guaranteed.
- Tolerate absent fields, since deployments that do not offer Chat and Cowork unified omit them from responses.